**Identical history, yet the messages cache missed**

Two consecutive Claude API requests can carry byte-identical conversation prefixes and still fail to share cached messages if one ran with thinking enabled and the other without it. That holds for all Claude models. A different effort level produces the same miss, since the API treats a change to the top-level `output_config.effort` as it treats a change to thinking parameters. Going from an omitted effort to the model's default value written out is no change at all, which makes it safe to pin the default in `output_config.effort`.